An infrastructure administrator, Paul, is asked whether the store that holds an MCP server's callback registrations needs persistence and backups. The answer in SEP-3415, the MCP Events extension (created 2026-10-05), depends on the TTLs (times to live) that the server grants for webhook subscriptions.

When granted TTLs are short, the extension does not require the subscription state to be durable. If the state is lost, clients create it again on their next refresh call to `events/subscribe`. For event types backed by a durable upstream, the client's persisted cursor (the opaque marker used to resume) covers the gap; that coverage is stated only for such event types. The exception is a server that grants no-expiry subscriptions, which would need this state to be durable. Paul should check which kind of grant his server issues before choosing the storage.